A regional buyer faces a shortage that is both urgent and big: a warehouse needs stock this week, and far more of it than a neighbouring site can spare. She wonders how an agent's rules might handle that.

StockPilot, the example inventory agent in Anthropic's Code with Claude 2026 workshop, addresses it in the transfer-versus-reorder rules of its reorder-policy skill. Those rules tell Claude to reorder from a supplier rather than transfer between warehouses when no warehouse has surplus, when the quantity is large, or when supplier lead time is comparable to transfer lead time anyway. For a shortage that is urgent and large, the instruction is to do both: transfer a bridge quantity now and place a purchase order for the remainder. Her case calls for that combined path. Whichever route applies, Claude is told to state which path it chose and why.